Noor, a data scientist, notices that her list of models in Claude Code is shorter than a colleague's in another department. Her manager also wonders how soon a policy change from IT reaches her laptop and where her usage figures end up.

Their company signs people in through Claude apps gateway, which maps identity provider groups to model allowlists and managed settings policies. After sign-in, three things follow:

- The model picker shows the models in the developer's `availableModels` allowlist, and the gateway enforces model access server-side.
- Managed settings apply at startup and refresh hourly.
- Telemetry routes to the organization's collector. By default that means OpenTelemetry Protocol (OTLP) metrics with token counts, model, and user identity, while logs and traces are per-destination opt-ins.

To get another model, Noor asks the gateway's administrator to change the allowlist that applies to her.